**Handing off test generation, refactoring and migration**

Test generation, refactoring, and moving code to a new version or language are the tedious tasks that Anthropic's case study says one AI coding assistant handles for its users with Claude. Beyond those chores, the assistant helps developers understand the codebase in front of them, so its support spans several aspects of the software development lifecycle. The product described is Tabnine.